Before a procedure code is chosen for a billable service, that service gets searched, and the rule covers every item abstracted from the clinical note rather than a selection of them. An office visit, a lab panel and a dispensed supply on the list would each be looked up first. This search-before-committing instruction is given to Claude in "Find each code with the lookup tools," the second step of the procedure-coding skill that Anthropic publishes in its anthropics/healthcare repository on GitHub.